The status of MCP tunnels on Claude Platform is research preview, on the Claude API. To use this link between a workspace and private Model Context Protocol (MCP) servers, request access through the form at claude.com/form/mcp-tunnels. The preview comes with these terms:

- The feature is provided "as-is", without any uptime, support or continuity commitment.
- It depends on Cloudflare, a third-party network provider that makes no availability commitment for the underlying transport.
- Anthropic may modify or discontinue it at any time.